An analyst named Kofi maintains his organization's usage dashboard. In mid-November the line counting sessions dipped, although nobody reported using Claude less, and he began to suspect a broken pipeline.

If his organization runs Cowork cloud sessions and exports telemetry through OpenTelemetry, a release change can account for the dip. Claude Code 2.1.326 (November 16, 2026) changed Cowork cloud sessions to hold an organization's OpenTelemetry export until the first turn. Under that change, a session that got no message sent nothing at all. As a result the `claude_code.session.count` metric can fall, because Cowork cloud sessions that are started and never messaged are no longer reported. Kofi should annotate his chart at that release and be careful when comparing `claude_code.session.count` from before it with values from after it, since a lower number can reflect empty sessions dropping out.